**I've trained myself never to double-tap `Ctrl+L` in Claude Code because it wipes the conversation. A coworker says it only blanks the screen. Who's right?**

Each of you is remembering an older version of Claude Code. Before v2.1.238, pressing `Ctrl+L` twice inside two seconds ran `/clear`, the command that starts a new conversation. That's your memory. From v2.1.260 up to but not including v2.1.280, `Ctrl+L` cleared the screen in fullscreen rendering (a research preview), and `Cmd+K` did too in terminals where it reached Claude Code. That's your coworker's.

From v2.1.280 on, `Ctrl+L` in fullscreen rendering redraws the screen and keeps the conversation and your input. To begin a new conversation, run `/clear`.